A clinic's office manager posted `@Claude only respond in this channel when someone @-mentions you` at the top level of the front-desk Slack channel. Claude never confirmed, and it is still replying to untagged messages about parking and lunch orders.

When Claude Tag (Claude in Slack) doesn't confirm that request, the channel's Configure page makes the same change:

1. Find any Claude reply in the channel and open the **Configure** link in its footer.
2. Turn off the **Respond automatically** toggle.
3. Click **Save**.

There is one case she can't resolve alone. If the Configure page says an admin has locked the channel's settings, she has to ask an admin to turn automatic replies off for the channel. Here the admin is whoever manages the organization's Claude account at claude.ai, who is often not the Slack administrator.